**A typed result from an inline JSON schema (TypeScript)**

You can write a schema literal directly in TypeScript and receive Claude's structured output, a response that conforms to the schema, already typed. Mark the literal `as const`, call `client.messages.parse()`, and read `response.parsed_output`, whose type is the described object or `null`. The wrapper that makes the literal usable as `output_config.format` is `jsonSchemaOutputFormat`, exported by `"@anthropic-ai/sdk/helpers/json-schema"`.

```typescript
import { jsonSchemaOutputFormat } from "@anthropic-ai/sdk/helpers/json-schema";

const client = new Anthropic();

const response = await client.messages.parse({
  model: "claude-opus-5-6",
  max_tokens: 1024,
  messages: [{ role: "user", content: "Who wrote Middlemarch?" }],
  output_config: {
    format: jsonSchemaOutputFormat({
      type: "object",
      properties: { author: { type: "string" } },
      required: ["author"],
      additionalProperties: false
    } as const)
  }
});
// response.parsed_output: { author: string } | null
```